**Q: We currently force US-only model traffic for our Claude Managed Agents through a proxy and a runbook. Is there something built in?**

There is. Set `model.inference_geo` on the agent definition. This field, available under the `managed-agents-2026-04-01` beta header, pins the geography that serves the agent's model requests. It is validated against your workspace's residency policy and enforced on every turn.

A proxy or a runbook leaves the data residency guarantee outside the system that enforces it. With `inference_geo`, the constraint travels with the agent and holds even if the workspace policy changes after the agent shipped. A US pin in the Python SDK looks like this inside `client.beta.agents.create`:

```python
model={"id": "claude-sonnet-5-5", "inference_geo": "us"}
```